**Q: Armanino ran Claude through Amazon Bedrock, right?**

Yes. Anthropic's November 3, 2025 article "Building AI agents for startups" said that Armanino, one of the largest accounting firms in the US, deployed Claude in Amazon Bedrock. It reported two results: time spent on manual writing tasks fell by 65%, and follow-up clarifications dropped by 60%. Armanino appears in the article next to Campfire and ClassDojo, in the group of examples Anthropic used to show AI agents taking over repetitive work that would otherwise eat hours of staff time.